`quickdesign video subtitle` is the QuickDesign CLI command that adds karaoke-style captions to a video after it has been generated. The captions come from real automatic speech recognition (ASR), not from text burned in by the video model. The example below takes `./final.mp4`, applies the `tiktok` style in English and writes `./final-subbed.mp4`.

```bash
quickdesign video subtitle ./final.mp4 \
  --style tiktok --language en \
  -o ./final-subbed.mp4 --wait
```